**Q: Where does the JWT come from on EKS, on Google Cloud and on AKS? I'm mapping out Workload Identity Federation for three teams.**

Each cloud supplies an identity token that the workload exchanges for a short-lived Claude API access token:

- **AWS:** STS web identity tokens, or projected service-account tokens on EKS.
- **Google Cloud:** Google-signed identity tokens from the metadata server.
- **Microsoft Entra ID:** Managed Identity through the Azure Instance Metadata Service (IMDS), or Entra Workload ID on AKS.

All three have a provider tile in the Claude Console's **Connect workload** wizard. This setup is for workloads that call the Claude API directly. To call Claude through a cloud platform's own endpoint, use that platform's credentials instead.